Noisy eval scores and imperfect cost estimates can both mislead a team that is searching Claude model tiers and effort levels for a cheaper setup. Four safeguards address this. The pass mark is fixed ahead of round 1. A narrow pass is run at least twice before it becomes the configuration to beat. A narrow miss, within run-to-run noise, is tested again. A configuration skipped on projected cost is only deferred and can return. Together they form the decision machinery of the model × effort cost walk, which cannot run without them.